The Zoom plugin's SDK Upgrade Workflow splits an upgrade into hops, each a jump from one Zoom SDK version to a later one. Its default strategy is that patch and minor jumps can often be grouped, while major changes should be isolated into dedicated hops. The recommended hop pattern is:

1. `current -> next safe checkpoint`
2. `checkpoint -> next major boundary`
3. Repeat until latest